A product manager at a small software company uses Subtext to record user sessions. She has a backlog of recordings that she wants to go through, and she also has to keep the rules about private information in order. She wonders whether the Claude marketplace has a plugin that covers both jobs.

The answer is the Subtext plugin, listed in the Claude marketplace at claude.com/marketplace/plugins/subtext. Its listing describes its purpose as "Review Subtext session recordings and manage privacy rules," which matches her two tasks: looking over the recordings and handling the privacy rules.

The plugin carries the "Anthropic verified" label on its listing. To inspect it before relying on it, she can open the marketplace page and follow the "View source" link shown beside "Plugin source."